**Q: Our Claude invite link got forwarded further than I intended. Should I disable it or regenerate it, and what happens to people holding the old one?**

Both actions invalidate the forwarded link immediately. They differ in what comes next for your Claude Team or Enterprise organization.

Disabling invalidates all existing links, and nobody can join by link until it's re-enabled. Choose this to stop link joins altogether.

Regenerating creates a new link while invalidating the previous one. Choose this if you still want the right teammates to join by link, and share the new one with them.

In either case, the old link stops working for anyone holding it, and they'll need to ask an admin for a new link.